Decode a sample Microsoft Entra token before connecting an Azure workload to the Claude API, and read its `ver` claim. If it says `2.0`, one default in the Claude Console will be wrong for you: the **Connect workload** wizard's **Microsoft Entra** tile preselects v1, which exists for tenants that have registrations still emitting v1.0 tokens. The option you need is **v2.0 (login.microsoftonline.com)**, and you must pick it yourself in the **Token issuer** selector.